The newest Claude Opus model and Claude Haiku 5.5 fill two different roles on Claude Platform. Opus, left at its default effort level, is the suggested first choice for most agent workloads, and its results should be measured on your own workload. Haiku 5.5 sits at the low-cost end. It suits work that is high in volume and sensitive to latency, provided the outputs are ones you can check.